"Cut it by 30%" sounded sensible to Tom, a bike shop owner, until he realized he had no idea what that meant for his monthly bill. He wants proposals about his advertising spend in terms he can picture.

That gap is what the ad-manager skill in Anthropic's Small Business plugin is written to close. It tells Claude that every executed budget change must state the absolute monthly dollars before and after. The reasoning is that a percentage is a number an owner cannot feel: people approve it, then see the bill and discover they agreed to something they never imagined. The skill marks this request as bad:

```
Recommend reducing the retargeting budget by 30%. Proceed?
```

Under the rule, Tom should see what the campaign costs per month now and what it will cost afterward. In the skill's words, "The percentage can stay. It just cannot travel alone."